**`anthropic` (Python library): installation and client setup**

The `anthropic` package is Anthropic's Python library for calling the Claude API. Install it with `pip install anthropic`, or with `%pip install anthropic` inside a notebook. Once it is installed, import the `Anthropic` class and create an instance of it. That instance is the client, the object through which a program sends its requests to Claude.

```python
from anthropic import Anthropic

client = Anthropic()
```

The Claude Cookbook recipe "Summarizing web page content with Claude Haiku" begins with this setup before it fetches any page.